Election night fills a newsroom with 90 editors and producers, all watching the same results-summary agent in their browsers. Late arrivals get a `429` error when their page tries to connect. The newsroom runs one self-hosted Claude Managed Agents server, and each browser opens its own event stream, the live feed of a session's events.

The cap they hit is `limits.max_streams_per_session` (`CMA_LIMITS__MAX_STREAMS_PER_SESSION`). It is the most event streams that clients can have open on each server for one session and its threads, and it defaults to `64`. At the limit, opening another stream returns a `429`. Streams on the session's threads count toward the same total, so a page that also follows two threads uses three.

Set the value high enough for the whole audience, for example `300`, or use `0` for no limit. Restart the server after editing the settings file.